**Passing a plugin path to a monitor process**

A monitor process started by a Claude Code plugin can't look up the plugin's install path, data directory, or project root in its environment, since those path variables are not exported to monitors. The path has to be written into the monitor's `command` string. There, a `${...}` reference works at any position, so `${CLAUDE_PLUGIN_ROOT}` becomes the absolute path of the installed plugin version. Double quotes around the variable keep a path with spaces as one word.